**Q: New here. How do I get one project out of standalone Claude Design and into Claude?**

You need to be the project's owner, since nobody else can move a single project. On Team and Enterprise plans, artifacts must also be on for your organization, and on Enterprise plans with custom roles, your role needs them too.

1. Open the project at claude.ai/design.
2. Start the review from the pop-up or from the banner at the top of the project.
3. Read the review, which lists what moves, what will work differently, and what stays behind. You can download a .zip copy here.
4. Confirm, and keep the tab open until the move finishes.
5. Open the project in Claude, where it's now an artifact on the Artifacts page.

Afterward, the standalone copy is permanently read-only for everyone.